**Q: I've shipped a few MCP servers. For a "next page" button in an in-chat widget, I believe the widget can hit my server's tool itself without routing through Claude. Correct?**

Correct. The `App` class in `@modelcontextprotocol/ext-apps` has `app.callServerTool({ name, arguments })`, which calls a tool on your MCP server directly, bypasses Claude, and returns the tool result to the widget.

```js
const result = await app.callServerTool({
  name: "fetch_order_details",
  arguments: { orderId: "1234" },
});
```

The `build-mcp-app` skill in Anthropic's `mcp-server-dev` plugin recommends it for data fetches that don't need Claude's reasoning. It names pagination, detail lookups and refreshes as examples, so your "next page" button is one of the intended uses.